**The `bedrock-invoke` policy's resources for Claude apps gateway**

The `bedrock-invoke` IAM policy in the Claude apps gateway AWS example has to list two kinds of Amazon Bedrock ARN: the cross-region inference profiles and the foundation models underneath them. With `AWS_REGION` set to a US region and `ACCOUNT_ID` set to your AWS account ID, its `Resource` list is:

```json
"Resource": [
  "arn:aws:bedrock:${AWS_REGION}:${ACCOUNT_ID}:inference-profile/us.anthropic.*",
  "arn:aws:bedrock:*::foundation-model/anthropic.*"
]
```

The `us.anthropic.*` prefix matches the gateway's built-in model catalog. In a non-US region, add a `models:` block with that geo's inference-profile IDs and change the policy's ARN prefix to match.